# Runbook: Scheduling an Overnight Job on the Message Batches API

This runbook covers a nightly job that asks Claude to summarize each record in a large dataset. Data analysis of this kind is a typical use of the Message Batches API, which processes Messages requests asynchronously. The same steps fit its other common workloads: running thousands of evaluation test cases, moderating user-generated content in volume, and bulk writing such as product descriptions or article summaries.

**1. Submit in the evening.** The system works through each batch as fast as possible, and most batches are done in less than 1 hour. That figure describes the usual outcome and is not a guarantee.

**2. Poll for status.** The job learns that processing has ended by checking the batch's status. Space the checks out, because HTTP requests to the Batches API are rate limited.

**3. Watch the queue.** A second rate limit covers the number of requests within a batch that are waiting to be processed.

**4. Retrieve results when they open.** Access begins once all messages have completed or after 24 hours, whichever comes first. Do not design the job around reading partial output a few minutes in.

**5. Plan for the 24-hour cutoff.** A batch expires if processing is not complete within 24 hours. Current demand and your own request volume can slow processing, and when that happens more requests might expire.

**6. Set downstream deadlines accordingly.** A morning report will usually have its summaries in time, but it should tolerate a night when the batch is still running.